Check your model ID when you plan to trace Claude API traffic in an observability platform. The supported IDs are `claude-haiku-4-5-20251001`, `claude-haiku-5-5`, `claude-sonnet-4-6`, `claude-sonnet-5`, `claude-sonnet-5-5`, `claude-sonnet-5-6`, `claude-opus-4-5-20251101`, `claude-opus-4-6`, `claude-opus-4-7`, `claude-opus-4-8`, `claude-opus-5`, `claude-opus-5-5`, `claude-opus-5-6`, `claude-mythos-preview`, `claude-mythos-5`, `claude-mythos-5-1`, `claude-mythos-5-2`, `claude-fable-5`, `claude-fable-5-1` and `claude-fable-5-2`. An ID in that group works with OpenTelemetry export, the Claude API feature that can emit a span for each model request and each tool use it runs.